`anthropic.APIStatusError` is the exception to catch in the Anthropic Python SDK for failed Claude Messages API requests. Its `status_code` allows branching, for example 429 for rate limit exceeded and 500 for a server error. Stop reasons are handled separately, inside the `try` block, after the call succeeds.

```python
client = anthropic.Anthropic()

try:
    response = client.messages.create(
        model="claude-opus-5-6",
        max_tokens=1024,
        messages=[{"role": "user", "content": "Hello!"}],
    )
    if response.stop_reason == "max_tokens":
        print("Response was truncated")
except anthropic.APIStatusError as e:
    match e.status_code:
        case 429:
            print("Rate limit exceeded")
        case 500:
            print("Server error")
```